`no_runner_registered` is a `CLAUDE_RUNNER_SPAWN_REASON` value (orchestrator on Claude Code v2.1.318 or later) in self-hosted environments, a public beta on Team and Enterprise plans. It means no runner registered for the previous spawn request within `--expected-spawn-seconds` and Anthropic recorded no failure report. Check the session's earlier orchestrator log lines. `stop: no nack for session=` or `nack failed session=` means no report was recorded, so read any hook error before it. After `ok session=`, confirm the runner started and registered in time. If no replica logged the request, look for orchestrator restarts and `poll failed` lines.